Months ago, a developer of an appointment-reminder service for veterinary clinics added an `export ANTHROPIC_AUTH_TOKEN=...` line to her shell startup file and forgot about it. Today she runs `ant auth login`, the browser sign-in of Anthropic's `ant` command-line tool for the Claude API. The sign-in succeeds, yet later commands behave as if it never happened.

She has hit the most common `ant` authentication trap. The sign-in stores a profile, a saved set of settings and tokens, but an exported `ANTHROPIC_API_KEY` or `ANTHROPIC_AUTH_TOKEN` overrides every profile. From `ant` 2.17.0 there is one exception: a profile passed with `--profile`.

Two clues confirm the diagnosis. `ant` prints a note about the override on stderr, and this command reports which credential source won:

```sh
ant auth status
```

Once the variable is unset, the profile can be used.